**A sync job that lists Claude Tag Bundles and then changes them**

Picture a job that first lists an organization's Bundles with `GET` and then updates Claude Tag with `POST` or `DELETE` calls. In the beta Claude Tag API for Claude Enterprise organizations, the listing step depends on `read:claude_tag` and the changing steps depend on `write:claude_tag`, so its Enterprise Admin API key needs the pair. With the write scope alone, the job would get each changed resource back in the change's response but could not call the `GET` endpoints. Other scopes grant nothing here.